**Plan mode entry in Claude Code 2.1.0**

Plan mode in Claude Code, Anthropic's agentic coding tool for the terminal, became available without an approval step in version 2.1.0. That release removed the permission prompt that used to appear on entering plan mode, so users can now enter it directly. Version 2.1.0 also recolored the "Interrupted" message, changing it from red to grey so that it has a less alarming appearance.